Jonas edits the `deploy-api` server entry in the `.mcp.json` file at the root of his Claude Code plugin, but the plugin keeps running a different configuration. It turns out the same name also appears in his manifest.

Load order explains the behavior. For a plugin's MCP (Model Context Protocol) servers, Claude Code reads `.mcp.json` at the plugin root first. It then goes through each shape declared under `mcpServers` in `.claude-plugin/plugin.json`, in order, and a server name declared later replaces an earlier one. Given this manifest:

```json
{
  "mcpServers": [
    "./mcp/servers.json",
    { "deploy-api": { "command": "node", "args": ["${CLAUDE_PLUGIN_ROOT}/server.js"] } }
  ]
}
```

the inline `deploy-api` wins over a `deploy-api` in either `mcp/servers.json` or `.mcp.json`. Jonas can edit the last declaration, or remove the duplicates so that only the one he wants remains.